**A mapping that has no effect**

Diego maintains tooling for a university research computing group. He paired Opus 4.7 with the group's Amazon Bedrock profile in a Claude Code settings file, labeling the entry with the team nickname `lab-opus`. Nothing changed, and Claude Code kept requesting the built-in model ID.

The problem is the key. In Claude Code's `modelOverrides` setting, which maps Anthropic model IDs to provider-specific strings, each key must be an Anthropic model ID as listed in Anthropic's Models overview. Unknown keys are ignored, so the nickname did nothing. The corrected entry uses the real ID:

```json
{
  "modelOverrides": {
    "claude-opus-4-7": "arn:aws:bedrock:us-east-2:123456789012:application-inference-profile/opus-prod"
  }
}
```

If Diego later maps a model whose ID is dated, he must include the date suffix in the key exactly as it appears in the Models overview.